A strategy lead at a travel company finds a competitor analysis in a shared folder and wants to cite it in a planning meeting. Before she does, she needs to know whether the findings are a week old or a year old.

Had the document come from the competitive-brief skill in Anthropic's marketing plugin, it should carry that information. The skill, which users trigger with `/competitive-brief` or by asking for a competitive analysis, researches competitors and compares their positioning, messaging, content strategy and market presence. Its output instructions tell Claude to present the full competitive brief with clear formatting and to note the date of the research.

The stated purpose of the date is that the user knows how fresh the data is. The strategy lead can read it and judge whether the brief is current enough for her meeting or needs new research.